Sending setup a second time for a Slack channel that is already set up has the effect of an update in the Claude Tag API, a beta for Claude Enterprise organizations. Expect the errors that an update returns. A refusal leaves the channel's stored values in place, with the reply mode exception following a `409` as the sole carve-out. This is how the Set Up Slack Channel request treats an existing channel.